# Code review: a Python script whose Claude traces look wrong

The author wants OpenTelemetry spans (timed, attributed steps) from the anthropic Python SDK, a beta feature, and reports missing spans. The submitted code:

```python
import anthropic
from opentelemetry import trace
from opentelemetry.sdk.resources import Resource
from opentelemetry.sdk.trace import TracerProvider
from opentelemetry.sdk.trace.export import SimpleSpanProcessor
from opentelemetry.sdk.trace.export.in_memory_span_exporter import InMemorySpanExporter

client = anthropic.Anthropic(open_telemetry=False)
client.messages.create(
    model="claude-sonnet-5-5",
    max_tokens=100,
    messages=[{"role": "user", "content": "Hello"}],
)

provider = TracerProvider(resource=Resource.create({"service.name": "otel-cookbook"}))
provider.add_span_processor(SimpleSpanProcessor(InMemorySpanExporter()))
trace.set_tracer_provider(provider)

WATCHED = ["anthropic.messages.create", "anthropic.beta.sessions.events.send"]
```

**Comment 1: the constructor argument disables spans.** `open_telemetry=False` switches spans off for this particular client. Keep it for a client you don't want traced. For this one, write `anthropic.Anthropic()`, which needs no tracing arguments because the SDK emits into the global provider.

**Comment 2: the order is wrong.** The provider setup itself is right: create the `TracerProvider`, attach processors with `add_span_processor`, then make it global with `trace.set_tracer_provider(provider)`. It has to happen before the first call that should be traced, so move those three lines above `client.messages.create(...)`.

**Comment 3: the second watched name won't match.** Span names are `anthropic.` followed by the dotted API method with `beta` removed. The Managed Agents call `client.beta.sessions.events.send()` is therefore recorded as `anthropic.sessions.events.send`. The first entry is correct for `client.messages.create()`.

**Comment 4: retries.** The pull request description proposes counting spans to measure retries. That count won't reveal them, because the SDK records one span for the entire call with its retries inside. Read `http.request.resend_count`, which the span carries when the SDK retried.